An Owner may want to stop Claude Tag artifacts, the claude.ai pages published from Slack sessions, from being shared with the entire organization. That limit leaves other routes open. Channel members who have a Claude account in the organization can share a page with other people in it, and with any other channel where both the member and Claude are present, even a public one. The control is the **Organization-wide sharing** toggle, found under **Organization settings > Artifacts**.